**`thread_not_found` from a change of caller**

`thread_not_found` is what a continue request receives when its sender differs from the creator of the message thread, a server-held conversation in beta on the Claude API. The 404 applies to a request from another organization or workspace, and to one from another user or service account. A thread that was created with a workspace key (legacy) stays with that key, so every turn must use it. On Claude Platform on AWS, sign all requests of the thread with credentials for the IAM role or IAM user that sent the create request.